The Claude Code VS Code extension gives you three points at which to check Claude's work. Before Claude starts, you can approve a plan. While it works, you can review each edit as Claude proposes it. Once the edits are made, you can read the changes afterward. Undoing is handled separately from these three checks: to take back edits, you rewind your files to an earlier message in the conversation.